A developer maintains a file-tidying bot for a publishing house. One removal keeps returning to the bot's retry queue, always with this 503 body:

```text
Anthropic cannot establish where an organization's data is stored, so nothing was deleted.
```

In the Claude Compliance API, this response carries the error code `organization_data_location_unknown` in `error.details.error_code`. It can come from `DELETE /v1/compliance/apps/projects/{project_id}` on a project in the new projects experience, or from `DELETE /v1/compliance/apps/chats/files/{claude_file_id}` on one of its files.

Many 503s are transient, but this one is an exception: its `x-should-retry` header is always `false`, and resending produces the same response. The bot should take the item out of automatic retries. If the publisher still needs the content deleted, the next step is to contact its Anthropic representative with the `request-id` response header.